**Claude Code: supported operating systems**

Claude Code, Anthropic's coding tool that opens an interactive session in a terminal, runs on macOS, Windows and several Linux distributions, each with a minimum version. On a Mac it needs macOS 13.0 or later. On Windows it needs Windows 10 version 1809 or later, or Windows Server 2019 or later. The Linux distributions in its system requirements are Ubuntu 20.04+, Debian 10+ and Alpine Linux 3.19+.